**If I change the Sentry MCP address in the autofix quickstart, how many places need the edit?**

Three, and all must hold the same string. They are `mcp_servers[].url` in `agent.yaml`, the `SENTRY_MCP_URL` value in `src/fixer.ts`, and the URL that `agents/setup.sh` greps for. `src/sentry-login.ts` imports `SENTRY_MCP_URL` from `src/fixer.ts`, so the login script picks up that change.

The match is required because the Claude Managed Agents platform pairs credentials with MCP servers by URL. The quickstart's `CLAUDE.md` lists a credential URL that does not match `agent.yaml` as one cause of `mcp_authentication_failed_error` on the first fix, and it says to check that the URLs match.